**`description` and `rubric` look redundant to me. What goes in each when I define an outcome for Claude Managed Agents?**

They do different jobs on the `user.define_outcome` event. `description` says what to produce. `rubric` holds the criteria that the harness grades each iteration against, wrapped in an object of the form `{"type": "text", "content": <string>}`. In the Python SDK you send the event through the session's events endpoint:

```python
client.beta.sessions.events.send(
    session_id=session.id,
    events=[
        {
            "type": "user.define_outcome",
            "description": "Write a competitor-pricing report as report.md",
            "rubric": {
                "type": "text",
                "content": "- Every claim cites a source URL\n- No placeholder text, TODOs, or empty sections remain",
            },
        }
    ],
)
```

This event replaces `user.message` as the kickoff, so don't send both.